**`match.condition` on a Claude Tag domain entry**

`match.condition` is a string field in responses from the Claude Tag API (beta, Claude Enterprise only). It appears on a domain entry, the object that allows or blocks matching requests for a Bundle, and holds an extra condition on the request written in Common Expression Language (CEL). When the entry has no such condition, the value is `null`. The API reports this field but can't set it.